Renata wrote a log-scanning helper agent for her e-commerce codebase. It launches fine from her main Claude Code conversation, but produces an error when one of her parallel helper sessions starts it. Its definition contains:

```text
background: true
```

The helper is a subagent, and the session starting it is an in-process teammate in a Claude Code agent team (experimental, enabled with `CLAUDE_CODE_EXPERIMENTAL_AGENT_TEAMS=1`). In-process is the default mode, and the lead is the main session coordinating the teammates. An in-process teammate's own subagents run in the foreground, because a teammate's background work can't outlive the lead's process.

Claude Code returns an error when a teammate spawns a subagent whose definition sets `background: true`. A teammate's `run_in_background: true` request fails too, either with an error or by silently running in the foreground. Subagents launched from the main conversation follow the background default, so Renata can launch the scanner there.